**Moving faster across existing tools with Cowork**

Helping people move more quickly across their tools, without replacing their expertise or the software they depend on, is the purpose Anthropic gives for connecting Claude to enterprise apps. Among the services newly reachable as of February 24, 2026 were Harvey, WordPress, FactSet, LegalZoom, MSCI, Similarweb, Outreach, Clay, Apollo, Docusign, and Google Workspace's Calendar, Drive, and Gmail. These links are Cowork's connectors.